**Q: We rolled back from Claude Fable 5.2 to Claude Fable 5.1 mid-conversation and got zero errors. So all the reasoning carried over, right?**

No, a successful request doesn't show that. Claude Fable 5.1 can't read the thinking blocks (the stored reasoning in assistant turns) that Claude Fable 5.2 produces. On the switch back, the API drops the reasoning that Claude Fable 5.2 added, and it does so without an error.

The opposite direction behaves differently. A conversation that moves from Claude Fable 5.1 to Claude Fable 5.2 keeps its reasoning. Plan rollbacks knowing that turns on Claude Fable 5.1 run without whatever reasoning Claude Fable 5.2 contributed.